Three endpoints on `auth.claude.com` check which app is calling: `/v1/oauth/par`, `/v1/oauth/token`, and `/v1/oauth/revoke`. In Claude Platform OAuth (beta), your back end can satisfy that check with a short-lived JWT that your identity provider, not your app, issues and signs. Its `aud` is your app's configured audience. The JWT is the client assertion, and the scheme is JWT client authentication under RFC 7523. `client_id` is still required beside it, and a confidential client may use a client secret instead.